A thorough review of the current directory, covering what it does, code-quality issues and concrete improvements, is the fallback job in Claude's Python orchestration mode example. It applies only when no command-line argument is supplied. Otherwise the first argument wins. Either prompt goes to a new agent whose multiagent mode starts switched on, with unsandboxed bash access to your machine. The logic lives in the script's main block:

```python
task = (
    sys.argv[1]
    if len(sys.argv) > 1
    else "Explore the current directory, then give a thorough review: what it does, "
    "code-quality issues, and concrete improvements."
)
agent = ModeAgent(MODEL)
print(agent.turn(task))
```